**Headers for the Compliance API "Get project details" endpoint**

`anthropic-version` and `x-api-key` are the two headers listed for `GET /v1/compliance/apps/projects/{project_id}` in the Claude Compliance API. Both take strings, and `x-api-key` is optional. The example request for the endpoint does not use `x-api-key`: it sets `anthropic-version` to `2026-10-21` and passes the compliance API key as a Bearer token in the `Authorization` header.

```bash
curl https://api.anthropic.com/v1/compliance/apps/projects/$PROJECT_ID \
    -H 'anthropic-version: 2026-10-21' \
    -H "Authorization: Bearer $ANTHROPIC_COMPLIANCE_API_KEY"
```